Position tells a parser nothing reliable about a Claude Sonnet 5.6 response. The first content block might be text on one call and a `thinking` block on the next, since the Messages API can place thinking at the start of any reply from this model. A helper built on `content[0].text` therefore fails whenever thinking leads. The dependable signal is each block's `type`, checked in Python like so:

```python
answer = [block.text for block in response.content if block.type == "text"]
```